An engineer at a sales-coaching startup wants a program on a Linux server that joins customer calls by itself. He has installed the Zoom plugin from Anthropic's anthropics/knowledge-work-plugins repository and wonders which of its skills to open first.

The one with the SDK in its name, `build-zoom-meeting-sdk-app`, is not the starting point. It describes itself as background reference for embedded Zoom meetings across web, mobile, desktop and Linux bot environments, and it says to prefer `build-zoom-meeting-app` or `build-zoom-bot` first, then route to it for platform detail.

For this engineer, the order is `/build-zoom-bot`, the workflow for bots, recorders and real-time meeting processors, followed by the reference skill when Linux specifics come up. Someone building an embedded or managed meeting flow would begin with `/build-zoom-meeting-app` instead.